**One tool for both a single result and many results**

A simple server schema, with Claude free to decide naturally how many results to show, is the goal behind one design choice for MCP app widgets. Rather than exposing a detail tool and a separate side-by-side tool, the developer writes one tool that takes an `items[]` array and moves the decision into the widget. A single entry (`items.length === 1`) is drawn as a detail view, and more than one becomes a carousel. The build-mcp-app skill in Anthropic's mcp-server-dev plugin calls this forking the layout by item count instead of by tool count.